Code with Claude: Extended San Francisco, the May 7, 2026 event for independent developers and early-stage founders, was not going to be livestreamed, Anthropic said. The company stated that the sessions would instead be recorded and that the recordings would be made publicly available after the event.